**Q: I came across something called Sprouts Data Intelligence in the Claude marketplace. What does it actually connect Claude to?**

Sprouts Data Intelligence is a listing in the Claude marketplace on claude.com that provides access to Sprouts.ai's B2B prospect database. B2B means business-to-business, and the database holds contacts and companies that you can look up as prospects. Access works through natural language queries, so you describe the prospects you want in ordinary words. The listing carries an "Add to Claude" link, and its tagline is "From query to qualified lead in seconds." That line is the listing's own description of the product.